Zoom RTMS does not auto-reconnect, so reconnection is the developer's job. The RTMS guide in the Zoom plugin (anthropics/knowledge-work-plugins) shows a handler for the WebSocket `close` event that uses exponential backoff: it calls `reconnect()` after `retryDelay`, then doubles the delay, capped at 30000 milliseconds, or 30 seconds.

```javascript
ws.on('close', (code, reason) => {
  console.log(`Connection closed: ${code} ${reason}`);
  
  // Implement exponential backoff
  setTimeout(() => {
    reconnect();
  }, retryDelay);
  
  retryDelay = Math.min(retryDelay * 2, 30000);
});
```